**What checks does Delight.ai run on its support conversations, and when do they happen?**

There are checks at two points, as Clara Park of Sendbird's AI/ML team explained when Anthropic asked about Delight.ai's multi-model architecture. While a support conversation is under way, Delight.ai runs safeguards against prompt injection. Her example was someone falsely claiming that a paid membership is free.

Once the conversation ends, a separate analytics pass takes over. That pass does three things: it classifies topics, analyzes sentiment, and checks for hallucinations. Park's starting point was that different tasks have different criteria, which is how the team approaches deciding which model handles what.